**Before I paste this into production, can someone explain the flags?**

```bash
spire-server entry create \
  -spiffeID spiffe://prod.example.com/ns/inference/sa/worker \
  -parentID spiffe://prod.example.com/spire/agent/k8s_psat/prod-cluster/NODE_UID \
  -selector k8s:ns:inference \
  -selector k8s:sa:worker
```

The command registers a Kubernetes workload in SPIRE so it can authenticate to the Claude API through Workload Identity Federation. `-spiffeID` is the identity URI being assigned. The two selectors match pods in namespace `inference` with service account `worker`. `-parentID` is one node's auto-generated agent ID, and you fill in `NODE_UID` from:

```bash
kubectl get node <node-name> -o jsonpath='{.metadata.uid}'
```

Watch the scope: this parent covers a single node. For cluster-wide registration, parent the entry to a node alias so that it matches workloads on every node.